# Handoff notes: an agent that returns thinking blocks and compacts in the background

These notes are for whoever takes over the research agent. It calls the Messages API on the Claude API and sends thinking blocks back with each turn.

**The feature.** Background compaction sends a summary request, with `compaction={"type": "summarize"}` in the Python SDK and the beta `compact-2026-09-04`, and lets the agent keep working on its full history meanwhile. Treat it as a beta with limited model coverage. The Claude API supports 18 models, but other platforms support fewer, down to 7 on Microsoft Foundry (hosted on Azure), so recheck the model if the agent ever moves.

**Turns during the wait.** Whatever the agent appends while the summary is being written counts as kept turns: after the swap they follow the compaction block. On a model with preserved thinking, the thinking that we send back in those turns is not valid unconditionally. It stays valid only while the conditions for kept thinking hold. Two habits in the code should not be changed:

- Append during the wait, and never edit messages already in the history.
- Send the swapped history on the first request after the block arrives, so that thinking produced during the wait stays valid.

**When no block comes back.** The agent keeps its full history and continues. That attempt is over, and with no request pending the agent may send another one. The limit is on overlap only: a second compaction request must not start until the first has been swapped in or has failed.

**Timing.** Start the summary request while the context window still has room for the turns that will arrive during the wait.